**The address of my remote MCP server ends in `/sse`. For a Claude Managed Agents agent, should the server's `type` be `"sse"` then?**

Use `"type": "url"`, even for an address ending in `/sse`. An entry in the agent's `mcp_servers` array pairs that type with a `name` and a `url`:

```json
"mcp_servers": [
  { "type": "url", "name": "my-tools", "url": "https://my-mcp-server.example.com/sse" }
]
```

The array is a top-level field of the `POST /v1/agents` body, sent with the `anthropic-beta: managed-agents-2026-04-01` header. The `name` (`my-tools` here) is what an `mcp_toolset` tool refers to. The `url` matters for authentication too: no credentials go in this entry, and the vault that the session attaches through `vault_ids` contains credentials for that same MCP server URL.